**The `add-registry` command in Claude Cookbooks**

The Claude Cookbooks repository (anthropics/claude-cookbooks) offers code and guides for developers who build with Claude. It also contains a slash command file, `.claude/commands/add-registry.md`, whose job is to have Claude add a new entry to `registry.yaml` for whichever notebook is specified in the prompt. The file opens with a frontmatter block, the settings placed between two `---` lines:

```yaml
---
allowed-tools: Read,Glob,Grep,Edit
description: Add a new notebook to registry.yaml
---
```

Four tools are named in `allowed-tools`: Read, Glob, Grep and Edit. The description line states the purpose as "Add a new notebook to registry.yaml".

Below the frontmatter come the instructions, arranged as three steps. In the first, Claude reads the notebook at the specified path in order to understand its content. In the second, it checks that the notebook's author exists in `authors.yaml`, a file of author details keyed by GitHub username. In the third, it generates the `registry.yaml` entry itself.

That entry must carry six fields: `title`, `description`, `path`, `authors`, `date` and `categories`. The `path` value is the notebook's path relative to the repository root. The `authors` value is a list of GitHub usernames, filled with the username obtained during the author check, so the third step uses the result of the second. Reading the notebook also feeds the entry, since the title may come from the notebook's first heading and the description summarizes what the notebook teaches.